A production coordinator is laying out a post-results note that runs to fifteen pages and still carries the title from an older template, "Initiating Coverage". He asks how long the document should be and what the front page needs. The format checklist in the best-practices guide of the earnings-analysis skill, from the earnings-reviewer plugin in Anthropic's anthropics/financial-services repository, answers both questions.

An earnings update report is 8-12 pages, "not shorter, not longer", so fifteen pages must be cut. Page 1 uses an earnings summary format and has "EARNINGS UPDATE" in the title, not "Initiating Coverage". The title is also event-driven, along the lines of "Strong Q3 Results...". The length limit matches the guide's view that this kind of report is not comprehensive and stays focused on quarterly results.